A complex question about a Slack workspace is better handled as several small queries than as one. The suggested sequence opens with a search for the topic itself, continues with searches for what specific people contributed, and finishes with searches in specific channels. That three-stage breakdown, together with the warning against depending on just one search, is the instruction that the slack-search skill gives Claude in the Slack plugin of anthropics/knowledge-work-plugins.